**Troubleshooting: the first content block does not hold Claude's answer**

*Symptom.* Python code that calls the Claude API reads `response.content[0]` and does not find the reply text there.

*Cause.* A response's `content` is a list of blocks, and it can start with a thinking block. The first position is therefore not a dependable place to look for text.

*Fix.* Select the block by its type. The Claude Cookbook's synthetic test data notebook, which sets `MODEL_NAME = "claude-sonnet-5-5"` and `CLIENT = anthropic.Anthropic()`, does it this way:

```python
response = CLIENT.messages.create(
    max_tokens=8000,
    messages=messages,
    model=MODEL_NAME,
)
message = next(block.text for block in response.content if block.type == "text")
```

*Where to check.* A test-generation workflow built on that notebook calls the API in two places, and both need the same line.

The first is `get_test_data(prompt_template, examples, custom_planning=None)`, which asks Claude to invent values for a prompt template's `{{variables}}`. It obtains the generation prompt from `format_prompt_template_for_synth_evals`, places it in `messages` as a single user message, makes the call shown above and returns the text.

The second is `call_claude_with_template(prompt_template, variables)`, which samples Claude's response to a finished test case. It substitutes each value from the `variables` dictionary into the template and then sends the result as a user message, also with `max_tokens=8000`:

```python
filled_template = prompt_template
for var, value in variables.items():
    filled_template = filled_template.replace(f"{{{{{var}}}}}", value)
```

If only one of your two calls misbehaves, compare the line after `CLIENT.messages.create` in each and replace any index lookup with the `next(...)` expression.